**`sources` on a Claude Tag Slack workspace**

`sources` is the part of a Claude Tag Slack workspace object, in the beta Claude API, that names the settings level each value in `settings` comes from. The members `enabled`, `environment_id`, `guest_policy`, `model` and `reply_mode` each hold a single `BetaClaudeTagSettingSource` or null. `instructions` differs: it is an array of every level that contributes text, broadest first, in the order their text is joined. The array is empty when no level contributes any.